**Q: Claude incognito chats: used for training or not?**

Not used. Incognito chats, the temporary Claude conversations that stay out of your chat history and Claude's memory, are excluded from training. Anthropic's Privacy Center has more information on this. Exclusion from training is a separate matter from retention, and the two are easy to confuse. An incognito chat is still retained for 30 days by default, or longer when an organization has a custom data retention setting, which Enterprise plans offer. Incognito chats are available on Free, Pro, Max, Ultra, Team, and Enterprise plans.